# Worked example: four answers that passed, and why

In the recorded run of the Claude Cookbook guide "Retrieval augmented generation" (July 2, 2024), a retrieval augmented generation (RAG) pipeline built on Claude 3 Haiku answered questions about the Claude Documentation. Claude 3.5 Sonnet acted as judge and asked whether each answer matched the core information of a reference without contradicting it. All four answers below went beyond their reference, and all were marked correct.

**Missing turns.** Core fact: the Text Completions API returns an error when the prompt lacks the "\n\nHuman:" and "\n\nAssistant:" turns. The answer added that these turns indicate where human input and the assistant response begin.

**System prompts.** Core fact: a Messages API request supplies the system prompt in its `system` parameter, whereas a Text Completions API prompt puts that text before the first "\n\nHuman:" turn. The answer included code examples, which the judge considered helpful and consistent with the reference.

**Tool use pricing.** Core fact: requests that use tools follow the pricing of regular API requests, with more tokens in the total. Those tokens come from the `tools` parameter, tool use content blocks, tool result content blocks and a special system prompt. The answer listed all four with slightly more detail than the reference.

**PDFs.** Core fact: a user can upload PDFs and have Claude summarize them, which makes a long document easier to understand without reading all of it. The answer went on to question-answering and data extraction.

The same tolerance covered small gaps. An answer that gave a release date and the released features, but not the names of the tabs, also passed because the judge found the difference minor.